# How to Generate Chunk Summaries with Claude in Python

Summary indexing is a Retrieval Augmented Generation (RAG) technique in which each document chunk receives a short summary before it is embedded. This procedure follows the Claude Cookbook RAG guide (July 2, 2024) and uses the `anthropic` Python library.

**1. Supply the API key.** The guide's evaluation answers list two methods: pass the key directly when you initialize the Anthropic client, or set it in an environment variable named `ANTHROPIC_API_KEY`.

**2. Load the original chunks** from a JSON file, such as `data/anthropic_docs.json`.

**3. Call Claude once per chunk** and ask for a summary of 2-3 sentences. The model is `claude-haiku-5-5` with `max_tokens=1024`.

**4. Save the content and summary together** in a new file, `data/anthropic_summary_indexed_docs.json`.

The function `generate_summaries(input_file, output_file)` covers steps 2 to 4. In this condensed version of its body, `client` is the Anthropic client, `prompt` is the summarization request built for the current chunk, and `get_text` is the guide's helper for getting the response text.

```python
with open(input_file) as f:
    docs = json.load(f)

summarized_docs = []
for doc in docs:
    # build `prompt` from doc["chunk_heading"] and doc["text"]
    response = client.messages.create(
        model="claude-haiku-5-5",
        max_tokens=1024,
        messages=[{"role": "user", "content": prompt}],
    )
    summary = get_text(response).strip()
    summarized_docs.append({
        "chunk_link": doc["chunk_link"],
        "chunk_heading": doc["chunk_heading"],
        "text": doc["text"],
        "summary": summary,
    })

with open(output_file, "w") as f:
    json.dump(summarized_docs, f, indent=2)
```

Every output record has four fields. Three of them, `chunk_link`, `chunk_heading` and `text`, are copied unchanged from the input, and `summary` is the only new one. Run the function like this:

```python
generate_summaries('data/anthropic_docs.json', 'data/anthropic_summary_indexed_docs.json')
```